**`claudeCode.continueAfterReload`**

The `claudeCode.continueAfterReload` setting of the Claude Code VS Code extension determines what happens to interrupted work when the window reloads. At its default of `true`, Claude continues the step that was interrupted once the session is restored. The minimum extension version for this setting is v2.1.274, and it is changed through VS Code's settings search.